Short product reviews go through a moderation service on Claude Haiku 5.5, and so do very long forum threads. Urgent appeals go to Claude Opus 5.5 with `speed: "fast"`. The service's cost dashboard applies one flat rate per model and misprices some requests.

Two pricing rules on the Claude API apply here. On Claude Haiku 5.5, the rates depend on each request's prompt length under long context pricing, and that length counts cache reads and cache writes as well as uncached input. The dashboard must pick the rate request by request, using the full length.

The second rule concerns fast mode, available on Claude Fable 5.2 and Claude Opus 5.5, which gives up to 2.5x higher output tokens per second at twice the standard token prices. When a response's `usage.speed` is `"fast"`, the dashboard should price that request at the fast mode rates.